**A streaming request in Rust has two places to fail**

Code that streams from the Claude API in Rust handles errors at the call and again while reading. At the call, an error response, a client timeout or a connection failure comes back as the `Api`, `Timeout` or `Connection` arm of `CallError`. After the stream has started, an error event, a timeout or a lost connection comes back as `Event`, `Timeout` or `Connection` on `StreamError`. Import either type from the `anthropic` crate's root, and list specific patterns first, since matching stops at the first hit.

```rust
use anthropic::StreamError;

match err {
    StreamError::Event(error) => {}
    StreamError::Timeout(error) => {}
    StreamError::Connection(error) => {}
    _ => {}
}
```